**`organization_not_eligible` (HTTP 400)**

`organization_not_eligible` tells the caller of the Claude API's Create External Storage endpoint that the feature isn't offered to this organization. The endpoint, `POST /v1/organizations/external_storage`, is in beta (header value `efs-2026-10-01`) and registers a bucket in the organization's own cloud account. The code appears in `error.details.error_code` with HTTP status 400. The error's `message` gives more detail: it names the kind of organization, or, if no kind is named, it says to contact your Anthropic account team.